**Prompt review: asking Claude to join two datasets**

A colleague attaches a hemoglobin structure and a file of variant notes to a Claude chat and drafts this request:

```
Combine these two files.
```

The goal is reasonable. The Claude Academy course AI Fluency for Scientists (beta) teaches that AI can reconcile unlike kinds of data, process huge amounts, and handle unorganized, unclean or qualitative material. Questions that span separately kept data often go unanswered because manual joining is slow. The draft, however, names neither the steps nor the output. Compare the instruction from the course's hemoglobin exercise, sent after a sentence identifying the two datasets:

```
Bring them together. Read the note on each variant, group the variants by the effect it describes, and show them on a 3D structure that I can rotate and click. Then tell me what pattern appears that I couldn't see in either dataset alone.
```

**Comment 1: say how to treat the text.** The course prompt has Claude read every variant's note and sort the variants by the effect described.

**Comment 2: specify the view.** A structure that rotates and responds to clicks lets the scientist explore the result and inspect individual variants.

**Comment 3: ask for the finding.** The last sentence requests the pattern that neither dataset shows separately.

**Comment 4: keep the result checkable.** One of the course's three stated outcomes is asking for answers you can check, with code, assumptions and sources shown. The other two are getting help analyzing sensitive data without sharing it, and handing off a whole workflow while testing whether the result can be trusted.